Kwame is new to a data team and still learning what the shared `docs` server hands to Claude. He noticed that in auto mode Claude Code sometimes loaded the server's instruction packs without showing him anything, and he would like to approve each one himself.

The fix is an `ask` permission rule for MCP skills, the skills that an MCP (Model Context Protocol) server provides. In the terminal he runs `/permissions` and adds this to `ask`:

```text
Skill(mcp__docs__*)
```

From then on he sees a prompt each time Claude loads a skill from `docs`, including in auto, plan, and `bypassPermissions` modes. The rule needs Claude Code v2.1.331 or later. It concerns loads that Claude starts: when Kwame types a skill's command at the prompt himself, the skill can load without approval.